# Questions an administrator asks before adopting PR Steward

PR Steward is a Claude Code agent that works on open GitHub pull requests through a GitHub App. The answers here hold for sessions in an Anthropic-hosted environment.

**Can it edit our workflow files?** On github.com, it can push changes to workflow files if your installation of the app grants write on workflows. The app's base access is read and write on contents, pull requests, and issues. An installation can additionally grant write on Actions and read on checks and statuses.

**Does a session see only the repository of its pull request?** That repository is the starting point, and the session reads and writes it. Public repositories on github.com can be fetched as well. If your organization has added other github.com repositories for PR Steward, GitHub search on github.com can return results from them.

**Will it push only to the pull request's branch?** No such limit applies. Any branch in that repository that GitHub lets the Claude GitHub App push to is available to the session. Use GitHub's branch rules on the branches you want to guard.

**Could it loosen our protections or approve a pull request?** Anthropic's service refuses both when the session acts as its GitHub App. The refused requests are:

- approving a pull request
- changing branch protection, rulesets, or statuses
- writing check runs
- deleting a branch
- pushing tags

**What decisions remain with us?** Choose which repositories to add for PR Steward, review which optional permissions the installation grants, and set branch rules on the branches where pushes need limits.